Which effort level should a new Claude Fable 5.2 project try first? Effort is the control over thinking, tool calls, turn time, and token use, and the recommended first choice matches what the Claude API applies by default for this model: `high`. It is a starting point, and some use cases are better served by a lower or higher level. Test each move against your own evals before adopting it.